A busy buyer at a fabrication plant picks a heat-treat vendor and moves on without saying why. His manager later expects to see a tidy justification attached to the decision and finds none.

That gap is intended. In Anthropic's claude-for-manufacturing plugin, the `supplier-quote-request` skill writes a selection record when the buyer states which bid they chose, and its `buyer_reason` field is optional, typed as a string or null. It holds the buyer's own words verbatim, and the supplier-bid contract says it is "Never written for them." The skill therefore does not compose a rationale on the buyer's behalf.

If the buyer wants a reason on file, he states one and it is recorded in his words, as in the contract's sample data:

```yaml
buyer_reason: "Approved source, no tooling, fits the Example Hydraulics date."
```

When he gives no reason, none is supplied for him.